Claude Platform on AWS admits a caller to the beta Safety Cases API, once the Compliance API is on, when the calling IAM principal is allowed two groups of actions. One group is the IAM actions for Safety Cases; these cover every workspace, so limit who gets them. The other is the two AWS STS actions that every caller needs. The principal then authenticates with AWS credentials, and the `anthropic-workspace-id` header isn't needed.